`platform_vault_credential_created` and `platform_vault_credential_archived`, two activity types from the Compliance API endpoint `GET /v1/compliance/activities`, use the same identifying fields. `credential_id` holds the credential's ID, such as "vcrd_01HX...", and `vault_id` holds the ID of the vault it belongs to, such as "vlt_01HX...". A vault is a workspace-scoped credential container on the Claude API platform, and `workspace_id` is optional on both types.

```json
{
  "type": "platform_vault_credential_created",
  "credential_id": "vcrd_01HX...",
  "vault_id": "vlt_01HX..."
}
```